**I've only ever used MCP servers that other people wired into apps. Is there an official walkthrough for writing the other side myself, and where should I begin?**

Yes. The Model Context Protocol (MCP) docs, version 2026-07-28, include a tutorial called "Build an MCP client". It walks you through an LLM-powered chatbot client that connects to MCP servers, and the client you end up with can integrate with all MCP servers.

Going through the "Build an MCP Server" tutorial beforehand helps, because it gives you an understanding of how clients and servers communicate. The complete code for the Python version of the client is in the `mcp-client-python` folder of the `modelcontextprotocol/quickstart-resources` repository on GitHub.